Which Zoom report to request depends on the question being asked. A count of meetings per day or of minutes used comes from the daily usage report. Who attended a meeting, and when each person joined and left, is in meeting details. Attendee, Q&A and poll data belong to webinar reports, while usage figures needed for billing purposes are in billing reports. These four types make up the Report Types table of "Usage Reporting & Analytics", a guide in the partner-built Zoom plugin for Claude.